**Comparison: customized outbound caller ID scopes for a site and for a user in Zoom Phone**

Zoom Phone has endpoints for customized outbound caller ID phone numbers at two levels, the phone site and the individual user. The granular OAuth scopes reference in the Zoom plugin, part of Anthropic's knowledge-work-plugins repository, gives a separate set of scopes for each level. The operations match, but the resource names and the available suffixes do not.

| Operation | Site scope | User scope |
|---|---|---|
| Add numbers | `phone:write:site_customized_number` | `phone:write:user_customized_number` |
| Remove numbers | `phone:delete:site_customized_number` | `phone:delete:user_customized_number` |
| List numbers | `phone:read:list_site_customized_number` | `phone:read:list_user_customized_number` |

In naming, the two columns differ by one word, `site` against `user`. Both use `write` for adding and `delete` for removing, and both put `list_` in front of the resource name for the listing endpoint.

The suffixes are where the sets part. Each site scope has to end in `:admin` or `:master`, as in `phone:write:site_customized_number:admin`. This is true of the whole Sites table, in which no endpoint has a scope without one of those two endings. The user scopes come in three forms. Removing a user's numbers, for instance, is listed with all of these:

```
phone:delete:user_customized_number
phone:delete:user_customized_number:admin
phone:delete:user_customized_number:master
```

The site equivalent has only two:

```
phone:delete:site_customized_number:admin
phone:delete:site_customized_number:master
```

Adding and listing a user's numbers are likewise available unsuffixed or with either suffix.